Ngozi Adeyemi maintains a small MCP server and tests it from three terminal windows. Every check she runs reconnects from scratch, and she wants the connection to simply stay open while she pokes at the server from whichever window is in front of her.

`mcpdo` does this. It is an experimental command-line client for the Model Context Protocol (MCP), delivered as a second bin inside the `@modelcontextprotocol/inspector` package, next to `mcp-inspector`. She connects a single time, the connection remains open, and any shell can then send commands over it. The idea resembles `ssh-agent`, which holds keys so they need not be loaded again.

```bash
mcpdo connect my-server
# later, in another terminal
mcpdo @my-server tools/list
```

Because `mcpdo` is marked experimental, Ngozi treats it as such when she builds habits around it.